For a Slack credential being added to a Claude Managed Agents vault, the refresh details include the endpoint `https://slack.com/api/oauth.v2.access`, a client ID, a refresh token and the scopes `channels:read` and `chat:write`. A Go program writes the first three as ordinary strings in `TokenEndpoint`, `ClientID` and `RefreshToken`. The scopes are joined with a space and wrapped with `anthropic.String` in `Scope`. These fields, along with `TokenEndpointAuth`, make up `anthropic.BetaManagedAgentsMCPOAuthRefreshParams`.

```go
refresh := anthropic.BetaManagedAgentsMCPOAuthRefreshParams{
    TokenEndpoint: "https://slack.com/api/oauth.v2.access",
    ClientID:      "1234567890.0987654321",
    RefreshToken:  "xoxe-1-...",
    Scope:         anthropic.String("channels:read chat:write"),
    TokenEndpointAuth: anthropic.BetaManagedAgentsMCPOAuthRefreshParamsTokenEndpointAuthUnion{
        OfClientSecretPost: &anthropic.BetaManagedAgentsTokenEndpointAuthPostParam{ClientSecret: "abc123..."},
    },
}
```